**Tool Annotations Interest Group and MCP file input descriptors**

The Tool Annotations Interest Group (Tool Annotations IG) is listed as a related group in the charter of the Model Context Protocol (MCP) File Uploads Working Group. The connection lies in how file input descriptors, the declarations that mark a file input on a schema, are classified. They count as a form of input-parameter metadata, and so they should remain consistent with the broader annotation taxonomy.